**Requiring approval for, or blocking, a connector's skills along with its unconfigured tools**

Controls set on individual tools have no effect on the skills a connector serves to Claude Code over the Model Context Protocol (MCP). An organization can instead tighten skills and unconfigured tools in one step. To make every skill load wait for approval, pick **Restrict to Always ask**. To stop all of the connector's skills, typed commands among them, pick **Restrict to Blocked**. Both are values of the connector's **Default restriction for unconfigured tools**, under **Organization settings > Connectors**.